Re-authorization needs no separate event type in the Zoom plugin's in-client OAuth example (the `zoom-apps-sdk` skill in anthropics/knowledge-work-plugins). During initial authorization, the frontend reads `code` and `state` from an event and posts them to `/api/auth/token`, where the backend exchanges them for tokens. When the app later calls `zoomSdk.promptAuthorize()` so that a user can grant additional permissions, the result arrives through that same listener and gets identical handling. The listener in both cases is `onAuthorized`, whose initial-authorization handler begins like this:

```javascript
zoomSdk.addEventListener('onAuthorized', async (event) => {
  const { code, state } = event;

  const response = await fetch('/api/auth/token', {
    method: 'POST',
    headers: { 'Content-Type': 'application/json' },
    body: JSON.stringify({ code, state })
  });

  if (response.ok) {
    showApp();
  } else {
    showError('Authorization failed');
  }
});
```